**Scripting Claude Code marketplace maintenance. Is there machine-readable output for remove and update? My `update --json` call exits 1.**

Both `claude plugin marketplace remove` and `claude plugin marketplace update` accept `--json` on Claude Code v2.1.287 or later. With the flag, the final line of stdout is a single JSON object saying whether the command succeeded, along with its message.

Your exit code most likely comes from leaving out the marketplace name. An `update` with no name, the form that refreshes every marketplace, rejects `--json` and exits `1`. Name the marketplace in each call:

```bash
claude plugin marketplace update your-marketplace --json
```